Dmitri, a front-end developer, is testing a Claude Code mod (a plugin whose behaviour lives in a hooks module) that shows a button and waits. If his test waits for the call to finish, he misses the state in the middle, and he also needs a way to imitate a click.

The kit in `claude-code/testing` covers both needs. To see what a dispatch does before it answers, he starts it unawaited, runs `await clock.settle()` on the mock clock from `mock.clock(on)`, and then looks at the state. The clock stays where it was, unlike with `advance(ms)`, which resolves the mod's waits as the clock crosses them. For the click he calls `$.ui.press({ plugin, key })`, which presses a `Button` the test rendered, as a click in the terminal does.